**Our Entra Global Admin doesn't use Claude at all. Does she need to sign up just to approve the Microsoft 365 connector? And does she have to redo it for each employee?**

Neither. Approval of Claude's Microsoft 365 connector happens a single time for the whole tenant, your organization in Microsoft Entra. A Global Administrator with a Claude account can approve from Claude; one without an account can approve in Microsoft Entra instead. If an Owner sent her a link from Claude, she can open it, sign in, look over the permissions, and accept. Be aware that what she approves can include permissions that let Claude change content, so decide what Claude is allowed to do right after the approval goes through.